The `enabled` flag, set to `true` or `false`, switches individual prebuilt tools on or off within `agent_toolset_20260401` in Claude Managed Agents. A developer can instead enable the whole set (file operations, bash, web search and more) at once. For the two web tools, `allowed_domains` and `blocked_domains` add restrictions by domain. This entry keeps the toolset on but turns off web search:

```json
{
  "type": "agent_toolset_20260401",
  "default_config": { "enabled": true },
  "configs": [
    { "name": "web_search", "enabled": false }
  ]
}
```